**I called `GET /v1/compliance/apps/artifacts/{artifact_version_id}` expecting the artifact's code, but there's no text anywhere in the JSON. Am I missing a field?**

No field is missing. That Claude API compliance endpoint, named "Get artifact metadata", is designed to return only a description of the artifact version, and the artifact text is never part of its response. To read the actual content, request the sibling `/content` endpoint instead. The two work together: the metadata call tells you the version's `md5`, `size_bytes`, `title` and `artifact_type`, and the `/content` call gives you the text those hash and size values were computed from.